A release engineer named Tomasz runs Claude Code reviews from a script and notices that small style remarks have stopped appearing in the output. He wonders whether something broke.

The change was deliberate. Claude Code 2.1.352 altered how `/code-review` works in `claude -p` and in VS Code when the model is Opus 5.5 or Fable and effort is set below max. Under those conditions the review looks for missed bugs and hides minor findings. The conditions matter: the changelog entry covers those two surfaces, those models, and effort levels below max.

To see the hidden findings again, Tomasz can add one of two flags, `--include-nits` or `--include-pre-existing`:

```
/code-review --include-nits
/code-review --include-pre-existing
```